At what point does a workspace get its storage and key assigned? On Claude Platform on AWS and on Claude Models on Google Cloud (Anthropic managed), you choose both during the setup in which you enable the feature for that workspace. The feature being enabled is Enterprise Frontier Safeguards (EFS), which Anthropic offers in beta.